A brewery has Claude type fermentation readings into a desktop logging program, working from the screen with mouse and keyboard. The agent runs on Claude Opus 4.8, takes the first action in each reply, and looks for it in `input.action`. The developer wants it on Claude Opus 5.6.

That on-screen control is computer use, and Claude Opus 5.6 supports it through the `computer_toolset_20260801` toolset. Two parts of the code change.

In the request, declare `computer_toolset_20260801` and drop the earlier version's beta header.

In the agent loop, the code that runs Claude's actions and returns results:

1. Handle every `tool_use` block in a turn, because Claude Opus 5.6 can send several actions at once.
2. Take the action from each block's `name`, not from `input.action`.
3. Echo each block's `toolset_name` on the matching result.

Anthropic's "Migrate from `computer_20251124`" steps cover the remaining changes.